**Getting, creating and updating envelopes from Claude**

Envelope and template work is spread over nine tools in one Claude marketplace plugin, and the names sort by their leading verb. Three start with `get`: `getEnvelopes`, `getEnvelope` and `getTemplates`. Two start with `create`: `createEnvelope` and `createEnvelopeWithDocuments`. Two start with `update`: `updateEnvelope` and `updateEnvelopeTabs`. The remaining pair is `resolveEnvelopeSendMethod` and `listEnvelopeDocuments`. All nine belong to the Docusign plugin for Claude.